Analyzing a PDF can mean examining its visual content as well as reading its text, and the Claude API handles both through the feature called PDF support. Only the new Claude Sonnet 3.5 was covered at the November 1, 2024 launch. Coverage grew to every Claude Sonnet 3.5 model on November 13, 2024.